How GitHub and Asana build on Claude was the subject of two talks given on May 6, 2026. Asana's Arnab Bose was the sole listed speaker for "Building with Claude Managed Agents and Asana AI teammates." GitHub's talk, "Caching, harnesses, and advisors: Building on Claude at GitHub scale," paired the company's Mario Rodriguez with Anthropic's Brad Abrams. The event that hosted these outside speakers was Code with Claude San Francisco.